Students at Priya's online music school complain about sound more than picture. She asks her developer whether the app can test the audio alone, and separately the camera, rather than running one large check.

The Zoom Probe SDK has targeted diagnostics for this, listed by the probe-sdk skill in the Zoom plugin for Claude as the third step of the lifecycle:

```js
diagnoseAudio(inputConstraints, outputConstraints, duration)
diagnoseVideo(constraints, { rendererType, target })
```

For sound, `diagnoseAudio` takes input constraints, output constraints and a duration. For the camera, `diagnoseVideo` takes constraints plus an object holding `rendererType` and `target`. The SDK's renderer path covers a video tag, WebGL, WebGL2 and WebGPU. Priya's developer would place these calls after permissions and devices have been requested and before the comprehensive diagnostics step.